**"Claude couldn't check your Slack workspace right now" (Claude Tag)**

Claude Tag, the Claude app in Slack, can show this notice to a sender in a channel shared across workspaces in an Enterprise Grid:

> Claude couldn't check your Slack workspace right now. Please try again in a moment. If this keeps happening, ask an admin of your workspace.

It means Claude couldn't finish checking the sender's workspace. The sender should try again. If the notice repeats and the Claude app isn't installed for the entire Slack organization, a Slack Org Owner or Org Admin should install it across the Grid.